# Who does what when `/asana-setup` runs

The Asana plugin in the anthropics/claude-plugins-official repository includes `/asana-setup`, a guide to the one-time job of connecting Claude Code to Asana's V2 MCP server. The command divides the work between Claude and the user.

| Task | Claude | User |
|---|---|---|
| Setup steps | Prints them | Follows them |
| OAuth app | Explains how to create it | Creates it in Asana |
| Client ID | Fills it into the command if it was passed as the optional `[client_id]` argument; otherwise leaves `YOUR_CLIENT_ID` | Supplies it |
| `claude mcp add` | Shows the command and does not run it | Runs it in their own terminal |

The user owns the app and its credentials because Dynamic Client Registration is unavailable on Asana's V2 server. Anyone connecting has to arrive with their own client_id and client_secret.

The command that Claude prints and the user executes is this one:

```bash
claude mcp add --transport http \
  --client-id YOUR_CLIENT_ID --client-secret \
  --callback-port 8080 \
  asana https://mcp.asana.com/v2/mcp
```

It uses the `http` transport, names the server `asana` and points it at `https://mcp.asana.com/v2/mcp`. Execution falls to the user because of `--client-secret`. That flag asks for the secret through a hidden TTY prompt, which works only in a real terminal, so the command's instructions tell Claude plainly not to run it.